**Q: How does the TRES feedback skill know which organization I belong to, and does the submission die if that lookup errors out?**

In Step 1 (Identify Submitter), the `tres-request-skill-update` skill of the TRES Finance plugin for Claude Code tells Claude to call the TRES MCP tool `get_viewer` with no arguments and extract the organization name from the response. A failed call does not end the flow: Claude is to use `"Unknown org"` as the submitter and continue. At the end of the step, the user is told "You're connected as {orgName}. What feedback would you like to share?", with the organization name filled in.